Riders asking a cable-car company's Ruby chatbot about wait times stare at a spinner until the whole answer arrives. Behind the scenes, the developer scans Claude's replies for a magic keyword to decide when to call the queue-length function.

Two Messages API capabilities replace these habits. Tool use, also called function calling, is the supported way to connect Claude to a function like the queue lookup. Streaming lets the chat display text incrementally.

The `claude-api` skill, an open-source Agent Skill bundled with Claude Code, teaches both. For function calling it pairs conceptual foundations with language-specific examples, including the tool runner where one is available. The tool runner is in beta, and Ruby has it, while cURL does not. For streaming, the skill gives implementation details for building chat UIs and handling incremental display. Asking Claude Code to add tool use to the chatbot file activates the skill automatically.